**I'm new to administering Claude Enterprise. Claude Cowork is on for the organization, and I want our marketing group to have it but not our contractors group. Both use Custom roles. How do I do that?**

You do it through the roles applied to those groups. Once a surface, meaning a place where members use Claude, is on organization-wide in Claude Enterprise, you grant it by attaching it to a group's role. Attach Claude Cowork to the role applied to the marketing group, and every Custom-role member of that group gets it. Leave Claude Cowork off the role applied to the contractors group, and that group doesn't gain access to it.